The OpenShell quickstart for Claude Managed Agents, in the anthropics/claude-quickstarts repository, splits each session's work between two places. Anthropic's servers run the agent loop. The agent's tool calls, such as its bash commands and file operations, execute on the user's own machine inside an NVIDIA OpenShell sandbox, and every session gets a sandbox of its own. OpenShell limits each sandbox to what the file `policy.yaml` allows, and it enforces that policy from outside the sandbox.